**Why gateway sign-in stops at "Contact your IT administrator"**

A developer looking for a gateway entry in Claude Code's terminal login picker won't find one, so the address of a Claude apps gateway (an organization's self-hosted SSO gateway) has to come from settings. If the developer instead ends up at a "Contact your IT administrator" message, check whether the managed settings set the login method but supply no address. That combination is `forceLoginMethod` present and `forceLoginGatewayUrl` missing, and adding the URL key completes the pair.